**Q: Where does the frontier tier go when I'm hunting for the cheapest Claude setup? Row one?**

Usually outside the table. Where a frontier tier exists above the default top row of your model × effort grid, treat it as an extension: run it to probe quality, and don't count it as a cost candidate. It has repeatedly priced above the top row's medium-effort cell, and in one measured migration it cost about 7× the configuration that eventually won. The placement is decided per workload by a cost-plausibility screen, which projects a tier's low-effort cost and compares it with the medium cell of the next tier down. That screen is one-sided by design: when the evidence is doubtful, the tier stays in the grid.